**Build image is Python 3.9. Can I use the Anthropic SDK's MCP helpers on it?**

Not on 3.9. The client-side MCP helpers, which convert Model Context Protocol tools, prompt messages and resources into Claude API types, ship in the Anthropic Python SDK's `mcp` extra, and that extra requires Python 3.10 or later. Move the image to 3.10 or newer, then install the SDK with the extra named in brackets:

```bash
pip install "anthropic[mcp]"
```

An "extra" is an optional dependency group of a Python package, so the helpers arrive as part of `anthropic` itself. You need them when your application manages its own MCP client connection, such as one to a local stdio server.